Marta leads a five-person backend team at a freight-booking startup. Each outage there is handled differently, and the write-up afterward often never happens. She wants one routine that Claude can follow from the first alert to the final review.

The incident-response skill in Anthropic's Engineering plugin fits that goal. It lives in the GitHub repository anthropics/knowledge-work-plugins, in the file `engineering/skills/incident-response/SKILL.md`. It manages an incident from detection through postmortem, the written review after resolution. Its workflow covers triage, communication, mitigation and a blameless postmortem, meaning one that looks at systems and processes rather than individuals.

The plugin is primarily designed for Cowork, Anthropic's agentic desktop application, and also works in Claude Code. Marta installs it with two commands:

```bash
claude plugin marketplace add anthropics/knowledge-work-plugins
claude plugin install engineering@knowledge-work-plugins
```